After an account cleanup, an operations lead at a publishing house wants an existing Claude agent on Amazon Bedrock to use a different IAM role. He expects a quick edit.

The agent is managed by the `anthropic_beta_bedrock_agent` resource of the Anthropic Terraform provider, and the role sits in `execution_identity`, the role that a session can take when its create-session request names none. That argument cannot be updated in place: changing it replaces the resource, meaning Terraform destroys and re-creates it.

Replacement is refused while `deletion_protection` is `true`, which is its default. He therefore works in two steps. First he sets the following and applies it:

```terraform
deletion_protection = false
```

Then he changes `role_arn` inside `execution_identity` and applies again. Replacing the agent archives the old one.